**Any keyboard shortcuts worth learning in a Claude Code terminal session? I keep retyping things.**

Four are worth learning early. Since retyping is your complaint, start with ↑, which brings up command history, and Tab, which completes commands. Typing `/` shows the commands and skills available to you, so you don't need to memorize their names. `Shift+Tab` cycles permission modes, the setting that determines which actions Claude can take without asking you first. Keep the two Tab shortcuts apart: Tab by itself is for completion, and `Shift+Tab` changes the permission mode.